**Worked example: taking stock of a Salesforce org with Cirra AI Salesforce Admin**

Suppose an administrator has taken over a Salesforce org and wants to learn what is in it. The Cirra AI Salesforce Admin plugin, available in the Claude marketplace on claude.com, has skills for this kind of review.

*Step 1: add the plugin.* The plugin's marketplace page offers an "Add to Claude" option. The plugin is designed for the Cirra AI MCP Server, and its included Cirra AI connector connects to mcp.cirra.ai.

*Step 2: choose the breadth of the audit.* The skill named sf-audit runs an org audit across Apex, Flows, LWC, the data model, permissions and other domains. It offers two kinds of scan. A full scan can produce 15 documents, according to the listing. A scoped scan gives a narrower report. An administrator who wants the broad picture would run the full scan, and one whose only question concerns permissions would use a scoped scan.

*Step 3: look at the sites.* Experience Cloud sites include communities, portals and help centers. The sf-experience-cloud skill, described in the listing as a Salesforce Experience Cloud site expert, lists these sites and inspects them. It can also show which Experience Builder templates are available.

After these steps the administrator has audit output from sf-audit and a list of Experience Cloud sites from sf-experience-cloud.